The mortgage payment task in the sample report of the Claude Cookbook "Tool evaluation" recipe (September 2025) shows that a Correct mark does not mean the tool worked smoothly. The agent, whose loop the recipe configures with `claude-sonnet-4-6`, returned `1013.37`, matching the expected answer. Getting there took 6 calls to the example calculator tool and 19.65 seconds. The agent's written Summary described an error on `^` for exponentiation and failed attempts to use rounding functions, and its Feedback on the tool raised both problems as things to fix.